A university lab's systems administrator, Tomás, is tracing where the environment for Claude's sessions in one Slack channel was chosen. He suspects that the value comes from a parent channel, and he wants to identify that channel and look at what it stores.

The `anthropic_beta_claude_tag_slack_channel` data source, part of the public beta Anthropic Terraform provider, reads a Slack channel set up for Claude Tag. With `include_inherited = true`, every member of its `sources` block names the settings level a value comes from. One level is `slack_parent_channel`, which appears under `sources.environment_id`, `sources.guest_policy` and `sources.instructions`. It holds a single read-only string, `slack_channel_id`. The `slack_channel` level uses the same attribute name, but here the value is the parent channel's identifier, starting with `slch_`.

The data source's `id` argument takes a channel identifier starting with `slch_`, so Tomás can look the parent up by that value. Leaving `include_inherited` out returns what that channel itself stores.